Marta organizes a regional trade fair and has a spreadsheet of exhibitor email addresses collected over several years. Her last invitation round came back with many bounces, messages returned because they couldn't be delivered. Before she sends the next round, she wants to check the list without throwing away addresses that still work.

AgentsVerify, a plugin listed in the Claude marketplace on claude.com, is described for this job. According to its listing, the plugin verifies email lists before outreach to reduce bounces and keep more valid contacts, including on catch-all domains. Both claims match Marta's problem: fewer returned messages, and more good contacts kept. To get it, she opens https://claude.com/marketplace/plugins/agentsverify and selects the "Add to Claude" link, which opens in a new tab.